A warehouse system written in Go lets Claude file restock reports through a tool. Since the team turned on live streaming of the tool's arguments, a report occasionally reaches the handler with its required body field missing. They assumed the schema generated from struct tags would have blocked it.

With `eager_input_streaming`, the Claude API no longer buffers or validates tool input, and several SDK tool helpers do not fill that gap. Go's struct tags, Java's annotated tool classes and Ruby's `BaseTool` let a missing required field through. TypeScript `betaTool()` and PHP's `BetaRunnableTool` hand `run`, the tool's implementation, whatever was parsed.

There are two correct options with these helpers. One is to validate inside `run`, checking the input against the tool's schema before doing any work. The other is to leave `eager_input_streaming` off for that tool, which restores the API's default of buffering and validating each parameter.